Renaming a custom tool in self-hosted Claude Managed Agents has a transition period: until existing sessions end, client code should recognize the previous name as well as the replacement. The rename itself goes into a new version of the agent, and both coordinators and clients must be pointed at that version. This procedure applies to deployments leaving 0.17.0 or earlier whose custom tools use a name that later releases stopped allowing, namely any name beginning with `ant__`.